Priya leads customer experience at an online shop and wants a weekly list of what shoppers actually asked the store's agent. Her developer has been saving questions to a separate spreadsheet at the moment they are sent.

If the agent runs on Claude Managed Agents, those questions can be read back from the beta List Events endpoint, `GET /v1/sessions/{session_id}/events`. Each one appears as an event of type `user.message`:

```json
{
  "id": "sevt_011CZkZGPp1iBcp4kaQSihUm",
  "content": [{ "text": "Where is my order #1234?", "type": "text" }],
  "type": "user.message",
  "processed_at": "2026-03-15T10:00:00Z"
}
```

The event has an `id`, the `type`, a `processed_at` timestamp, and a `content` array of blocks. The shopper's wording is in the `text` field of a block whose `type` is `"text"`. Passing `user.message` in the `types[]` query parameter limits the results to these events.